**One token, one workspace, even when several are enabled**

Suppose an external OIDC identity is allowed into two Anthropic workspaces through workload identity federation. The OAuth access token that it receives still does not span both. At exchange time the caller picks one of the workspaces that the rule is enabled for, and the minted token is scoped to that workspace alone. This single-workspace scoping is how the Claude API's `FederationRule` object issues tokens.